**Q: I've added TestDino's MCP server to my agent, but I'm new to this and can't tell whether it worked. How do I check?**

After reloading the client and opening a new chat, send the verification prompt that the TestDino README suggests:

```text
Use the TestDino connector. Call health and tell me which projects I have access to.
```

The prompt asks the agent to call `health` on the TestDino MCP server, the remote service linking AI agents to TestDino test data. The reply should contain three things: your identity, the connector scope, and the `projectId` values for the projects you can reach. Those `projectId` values are the ones to use in follow-up prompts.